**Q: When I'm rereading an earlier answer in the Claude Code VS Code panel and send a message, the view jumps to the bottom. My question also sticks to the top as I scroll. Are these configurable?**

Both are, through separate Claude Code extension settings that are on by default.

The jump comes from `claudeCode.scrollToBottomOnSend` (default `true`, v2.1.275 or later), which scrolls the conversation to the bottom whenever you send a message. Switch it off and the conversation stays where you left it.

The sticky question comes from `claudeCode.pinPrompt` (default `true`, v2.1.330 or later), which keeps your message pinned at the top while you scroll through Claude's reply. Uncheck it in VS Code's settings if you don't want the pin.